**Q: Every time I apply somewhere I forget half of what I've accomplished. Can Claude set up a spreadsheet to track it? What tabs make sense?**

Yes. Ask Claude for a Skills Portfolio Log, an Excel workbook that serves as an evidence bank of finished work. Five tabs cover it:

- **Project Log:** completed projects with metrics, tools, deliverables, team size and portfolio links
- **Skills Inventory:** skills with proficiency levels and proof points
- **Quantified Achievements:** resume-ready bullets with context and metrics
- **STAR Stories:** behavioral interview stories mapped to competencies such as Leadership or Collaboration
- **Learning Log:** courses, books and workshops with dates and certifications

You then pull from these tabs when writing resume bullets and cover letters.